**How to check whether a failed Create a plugin request was stored (Plugins API)**

Use these steps when a Create a plugin request to Claude Platform's Plugins API returned a `5xx` or its response never arrived.

**1. Send the same create again.** A marketplace normally holds only one plugin with a given name, so the response to the second request tells you what the first one did.

**2. If the resend succeeds,** the first attempt almost certainly stored nothing. Continue with the response you just received.

**3. If the resend returns `409 plugin_name_taken`,** look for `details.plugin_id` in the response. When it is present, get that plugin and test two things:

* The plugin is yours, meaning that its `created_by` is an `api_actor` with your key's `api_key_id`.
* Its `created_at` is not earlier than the time of your first attempt. Allow for your clock and the server's clock to differ.

When both tests pass, go on with that plugin. When either fails, or `details.plugin_id` is missing, follow the Plugins API's error guidance for `plugin_name_taken`.

**4. If the resend returns anything else,** handle it as a failed upload with that status. For example, `400`, `401`, `403`, and `413` mean that this request stored nothing and the cause needs fixing. A `429` means you wait for the time in `retry-after` and then send the upload again. A `503` with `error_code: "registration_pending"` means that the files were stored.